Checking only the server certificate is not enough when preparing certificates for a Claude Enterprise MCP tunnel, because the CA, or certificate authority, is subject to rules as well. An administrator who wants to know whether the organization's CA is acceptable, and one who has the same question about the server certificate, both need the same set of rules. That set is called the certificate requirements for MCP tunnels.